The property name `partialJSON` ends in four capital letters: `J`, `S`, `O` and `N`. In the Anthropic PHP SDK for the Claude API it belongs to `InputJSONDelta`, the delta type that a stream event carries while a tool call's input is arriving, and it holds one fragment of that input. On `->beta->messages` streams, the delta classes are the `Beta`-prefixed ones in `Anthropic\Beta\Messages`.

```php
// when $event->delta is an InputJSONDelta
echo $event->delta->partialJSON;
```